A partial `injection_location` object, one that names only `header` or only `body`, means different things in the two write operations on a Claude Managed Agents `environment_variable` vault credential. At create time the field you leave out defaults to `false`, so `{"header": true}` produces a header-only credential. At update time the fields merge one by one, so `{"body": false}` disables body substitution while `header` keeps its current value.